**Where does the user's city go for Claude web search?**

*Hello! I'm making an events finder on the Messages API, and the app already knows each person's city. Is there a structured field for it?*

Yes: add `user_location` to the web search tool to localize the results.

```json
{
  "type": "web_search_20250305",
  "name": "web_search",
  "user_location": {
    "type": "approximate",
    "city": "San Francisco",
    "region": "California",
    "country": "US",
    "timezone": "America/Los_Angeles"
  }
}
```

The inner `type` must be `approximate`. Beyond that, supply at least one of `city`, `region`, `country` or `timezone`, so a city alone is enough. `country` takes a two-letter ISO 3166-1 alpha-2 code, and an unsupported code causes a 400 error. `timezone` takes an IANA time zone ID.